Before version 2.17.0, `ant` (the Anthropic CLI) skips a profile named in `ANTHROPIC_PROFILE` when that profile doesn't exist. It prints no note, and it does not try the active profile in its place. A profile here is a login saved by `ant auth login`. If the environment also has no API key, auth token, Workload Identity Federation variables or platform settings, the Claude API request goes out with no credential. From 2.17.0 the missing profile is an error unless a key or token variable is set.